Teams testing SOX 404 internal controls over financial reporting need samples, workpapers, control assessments and test templates. Anthropic's Finance & Accounting plugin, found in the GitHub repository anthropics/knowledge-work-plugins, has a skill that generates these, named sox-testing. A warning comes with it: what it produces is not audit advice or legal advice, and its testing workpapers and assessments should go through review by qualified financial professionals before anyone relies on them in audit documentation.